"No such file" errors in an nf-core pipeline have two recommended checks in the nextflow-development skill's troubleshooting reference, part of Anthropic's bio-research plugin. The first is to use absolute paths in the samplesheet. The second is to verify that the files actually exist by listing them:

```bash
ls /path/to/file
```